**A second model for requests that the first one declined**

An application on the Claude API need not treat a declined request as the end of the road. It can have the request tried on a different model, either by relying on a server-side retry or by resending from its own client code. That different model is called the fallback model, and the signal for using it is a response whose `stop_reason` is `refusal`, with `stop_details` read first. Where the Resumable Messages beta is enabled, its instructions for this stop reason take precedence.